Setup for Anthropic's Eval-Driven Agent Development workshop has three steps: clone the repository and install dependencies, authenticate by exporting an API key, and build a Docker image named `cwc-pptx-render`. The image holds LibreOffice in a container, and the workshop's grader uses it.

```bash
# 1. Clone and install
git clone <REPO_URL>
cd eval-driven-agent-development
npm install

# 2. Authenticate
export ANTHROPIC_API_KEY=sk-ant-...

# 3. Build the render image (LibreOffice in a container — used by the grader)
docker build -t cwc-pptx-render .
```